**Requirements files and tests in commerce-agents**

`requirements.txt` in the anthropics/commerce-agents repository installs the seven packages and their pinned dependencies. `requirements-dev.txt` adds pytest and ruff, and `scripts/install.sh` runs the install. The direct command is:

```bash
pip install -r requirements.txt
```

Tests sit in two kinds of places. The root `tests/` folder holds the suites that span packages, covering both roles (shopping and merchant) on all three paths, and each package keeps a `tests/` folder of its own.